`downloads.claude.ai` is the host to test after the Claude Code `curl ... | bash` install fails with `curl: (56)` or `curl: (23)`, errors meaning that Bash didn't get the whole script. If you can reach that server, the original failure was likely intermittent, so run the install command again:

```bash
curl -fsSL https://claude.ai/install.sh | bash
```

You can also switch to an alternative install method, such as `brew install --cask claude-code` on macOS. Unlike a native install, a Homebrew install doesn't update itself by default.